**Presentation tools as a record of the screen**

Presentation tools, the UI components a commerce agent calls as tools, also tell the agent what is on screen. The layout sits in the messages array, in the arguments of the last presentation call, so the agent can resolve a phrase like "the first hotel" or "the third one down on the left." Anthropic's commerce agents guide (September 2, 2026) attaches a condition: the arguments must reflect the rendered layout. They should be structured as the UI is, in ordered rows and carousels, not as a flat list that the client rearranges.